Reading a portfolio, fetching live market data, and talking over potential trades can all happen in conversation with Claude when a user has a Questrade brokerage account. The Claude marketplace listing that makes this claim describes the connection as a "natural-language interface" to the account, and the component that provides it is the Questrade MCP server.